**Q: Ever since I enabled text-message codes on my Claude account, my phone app says "Update the app to sign in to this account." What version does it want?**

Signing in to Claude Mobile on an account with two-step verification needs a recent enough app. On iPhone or other iOS devices, that means Claude for iOS version 1.261023 or later. On Android, it's Claude for Android version 1.261030 or later. Update the app and try again; the same fix applies if you simply can't sign in to Claude Mobile without seeing that message. You'll then sign in as usual and enter the texted code on the "Confirm it's you" screen.